`PreSkillShellCommand`, a Claude Code hook event requiring v2.1.332 or later, offers three ways to stop an injected command, which is a shell command that runs while a skill or command loads. The hook can exit 2, return `permissionDecision: "deny"`, or return a top-level `decision: "block"`:

```json
{
  "decision": "block",
  "reason": "Destructive command blocked by hook"
}
```

The skill loads regardless. Where the command's output would have gone, Claude reads `[not run: blocked by hook: <reason>]`.